**Stricter treatment for a single built-in tool in Claude Managed Agents**

Requiring approval for `bash` does not force approval on file reads and edits as well. The agent toolset can use server evaluation (`auto`) as its default and give the shell its own `always_ask` policy, which pauses each command until the client confirms it:

```json
{
  "type": "agent_toolset_20260401",
  "default_config": { "permission_policy": { "type": "auto" } },
  "configs": [
    { "name": "bash", "permission_policy": { "type": "always_ask" } },
    { "name": "web_fetch", "enabled": false },
    { "name": "web_search", "enabled": false }
  ]
}
```

The exception is made in `configs`, whose entries override the default for one tool each.